Eleven read-only agent skills make up the package that Automations.app offers for working on Microsoft Advertising (Bing Ads) campaigns in Claude. Examples include microsoft-ads-budget-bidding, which evaluates budgets without spending money, and microsoft-ads-experiments, which designs tests without launching any campaign. The plugin that bundles all 11 is Microsoft Ads Optimizer.